**Building a spend panel for a session with workflow runs (Python)**

Suppose a Claude Managed Agents session (beta) has a budget of "500". The amount is in cents, so the cap is $5. Its agent starts a dynamic workflow run, a job that divides many documents among threads. The panel needs three readings.

**What has the run consumed?** `workflow_run` events won't tell you, as they carry no usage figures. Every thread of the run reports its own `usage`, so read it there:

```python
thread = client.beta.sessions.threads.retrieve(
    thread_id, session_id=session_id
)
print(thread.usage)
```

`client.beta.sessions.threads.list(session_id)` lists the session's threads.

**What happens at $5?** The run's model requests count toward the session's usage and the session's budget. On reaching the cap, all open runs pause and remain open. Each one that wasn't idle already sends `workflow_run.status_idle`.

The session itself may now show `idle`, because idle runs don't keep it `running`. Label that state "paused", never "complete": a session can be `idle` with every open run paused, whether at the budget (`budget_reached`) or following an interrupt.

**Was the budget the reason?** `workflow_run.status_idle` looks identical for a budget pause and for an interrupt, so the panel infers the cause:

- Session `stop_reason` is `budget_reached`: show "paused at budget".
- Session reports `requires_action`: check whether one of its threads sent `session.thread_status_idle` with `stop_reason` `budget_reached`.
- As an alternative in that second case, compare the session's `usage.list_cost` with its budget.